A reporting script that reads Claude's Slack access setup has worked for weeks. When Shira Wang reused its key to create a new access set, she got HTTP 403.

The beta Claude Tag API separates reading from changing. An API key needs the scope `read:claude_tag` for reads and `write:claude_tag` for changes, and creating a Bundle (a named set of access for Claude in a Slack channel or workspace) is a change. A key missing the needed scope receives 403 with `api_key_scope_missing` in `error.details.error_code`.

A second 403 concerns the kind of credential. If it is not a scoped API key bound at the organization level, the code is `organization_level_scoped_api_key_required`. Shira's fix is an organization-level scoped key that includes `write:claude_tag`.